**Q: I'm new to the Anthropic TypeScript SDK, and our project pins an older release. Which version do we need for claude-opus-5-5 and claude-sonnet-5-5? Did they ship together?**

They arrived in consecutive releases. Version 0.128.0 (2026-09-22) added support for claude-opus-5-5, and version 0.129.0 (2026-09-28) added claude-sonnet-5-5. The first release that includes both models is therefore 0.129.0, and a project pinned to 0.128.0 has the SDK's addition for claude-opus-5-5 only.

Version 0.128.0 also brought two tool-related additions in the same change as claude-opus-5-5: inline tool definitions and MCP (Model Context Protocol) tool-list pinning (beta).